The WeTransfer connector for Claude works from a request made in the chat. A user first connects a WeTransfer account, then asks to share a file from the conversation, such as a document, an image, an export or a generated asset. The connector uploads the file to WeTransfer and returns a shareable download link, and the user stays in the conversation throughout.